Which imports does a Java file need before it can message a Claude Managed Agents session? A user message travels as a session event, and the Java SDK's beta classes for it sit in an `events` package one level below `com.anthropic.models.beta.sessions`, where `SessionCreateParams` lives.

```java
import com.anthropic.models.beta.sessions.events.BetaManagedAgentsUserMessageEventParams;
import com.anthropic.models.beta.sessions.events.EventSendParams;

client.beta().sessions().events().send(session.id(), EventSendParams.builder()
    .addEvent(BetaManagedAgentsUserMessageEventParams.builder()
        .addTextContent("Summarize the repo README")
        .build())
    .build());
```

The full package name for both classes is `com.anthropic.models.beta.sessions.events`. Open the session's event stream before sending, because it carries only events that occur after it opens.